**Q: How many Claude calls per question in the Pinecone RAG example? Just the answer, right?**

Two calls, not one. The Claude Cookbook's Pinecone RAG (retrieval-augmented generation) tutorial, dated February 18, 2024 and written in Python for claude-2.1, uses Claude before retrieval and again after it:

```python
keyword_json = "{" + get_completion(create_keyword_prompt(USER_QUESTION))
answer = get_completion(create_answer_prompt(results_list, USER_QUESTION))
```

`get_completion` is the tutorial's helper that sends a prompt to claude-2.1, and the two `create_` functions build the prompts. The first call turns the user's question into search keywords in JSON. Between the calls, Voyage AI embeds the keywords and Pinecone returns matching product descriptions into `results_list`. The second call answers the original question from those descriptions.